**Worked example: four updates to a Claude Tag JWT bearer credential**

A Bundle holds an `oauth2_jwt_bearer` credential for `crm.example.com`. With this type, Claude Tag signs an RS256 JSON Web Token, exchanges it under RFC 7523, and sends the resulting access token in `Authorization`. Updates go to `POST /credentials/{credential_id}` under the Bundle's URL in the Claude Tag API (beta, Claude Enterprise only).

**1. Rename.** All other fields are kept.

```json
{"display_name": "CRM records"}
```

**2. Add a host.** The list is replaced whole, so both hosts are sent.

```json
{"allowed_hosts": ["crm.example.com", "reports.example.com"]}
```

This returns `400` with `credential_auth_required`, because the credential would match requests it didn't match before. The corrected body includes the secret:

```json
{
  "allowed_hosts": ["crm.example.com", "reports.example.com"],
  "auth": {"type": "oauth2_jwt_bearer", "private_key": "YOUR_PEM_KEY"}
}
```

The supplied `private_key` overwrites the stored key. Since `auth` is patched field by field for this type, `issuer`, `audience` and `token_endpoint` stay as they were.

**3. Reset a custom JWT lifetime.** Sending `null` resets an optional field. Changing an `auth` setting requires the secret again.

```json
{"auth": {"type": "oauth2_jwt_bearer", "jwt_lifetime_seconds": null, "private_key": "YOUR_PEM_KEY"}}
```

**4. Switch to `basic`.** No update can do this. `auth` must state the credential's current `type`, so the administrator deletes the credential and adds a `basic` one.

`gcp_service_account_key` credentials are patched the same way, with `key` as the secret. For `bearer` and `basic`, the `auth` sent replaces the entire object.